**Q: I've been telling colleagues that revoking our CMEK key makes every record Anthropic holds about us unreadable. Am I overstating it?**

Yes, that claim is too broad. Safety screening metadata remains readable after you revoke a customer-managed encryption key (CMEK), because it is retained under Anthropic-managed encryption and not under your key. This metadata consists of records derived from Anthropic's automated safety scans, such as pattern identifiers and match indicators. It is not conversation content. Your description should also mention that Anthropic may preserve specific records under Anthropic-managed encryption in three narrow cases: legal requirements, exigent risk of serious harm, and violations of Section D.4 of the Commercial Terms of Service or equivalent terms.